**Q: First run of my Claude prompt eval came back with a combined score of 7.5. Is that good? Can I call it done?**

That number doesn't tell you much in isolation. The combined score, which merges the model grader's score with the code grader's syntax score, reflects both the semantic quality and the technical correctness of the generated code. Its real value comes from comparison as you iterate on your prompt design.

Treat 7.5 as your baseline. Change the prompt, for instance by adding "Do not add any comments or commentary or explanation", run the evaluation again, and compare the new score with the old one. The comparison shows whether your change actually led to better, more reliable code generation.